**Q: I'm new to MCP elicitation. How many kinds of "pick from a list" schemas did the 2025 enum proposal define?**

Five. SEP-1330, the Model Context Protocol (MCP) proposal created on 2025-08-11, included a meta-schema (a schema describing valid enum schemas) in which `EnumSchema` is a `oneOf` over five definitions:

```json
"EnumSchema": {
  "oneOf": [
    { "$ref": "#/definitions/UntitledSingleSelectEnumSchema" },
    { "$ref": "#/definitions/UntitledMultiSelectEnumSchema" },
    { "$ref": "#/definitions/TitledSingleSelectEnumSchema" },
    { "$ref": "#/definitions/TitledMultiSelectEnumSchema" },
    { "$ref": "#/definitions/LegacyEnumSchema" }
  ]
}
```

The first four combine single or multiple selection with untitled or titled values, where a title is a display name for a value. The fifth, `LegacyEnumSchema`, keeps the older `enumNames` form for backwards compatibility. This is the design as accepted in a Final SEP, and the current MCP specification takes precedence wherever the protocol has since changed.